Aisha is building a chat bot for her platform team. It should post "now one config for everyone" or "now per-team configs" whenever an administrator changes how Claude Code is centrally configured, and it needs to know the direction of the change.

The Claude Compliance API activity `org_claude_code_managed_settings_mode_updated`, returned by `GET /v1/compliance/activities`, holds both ends. The serving mode says whether Claude Code managed settings come from a single organization-wide document or from group-based profiles. `previous_mode` is the mode immediately before the change, and `current_mode` is the mode immediately after it. An excerpt of a record:

```json
{
  "type": "org_claude_code_managed_settings_mode_updated",
  "previous_mode": "org_level",
  "current_mode": "group_based"
}
```

Each field takes one of three values: `"group_based"`, `"org_level"` or `"unspecified"`. Her bot needs a third message for `"unspecified"` rather than a two-way branch.